A youth soccer league stores its automation's conversation history in a database table with a fixed list of allowed fields. Claude fills in fixtures through a desktop scheduling program. Whenever results pass through that table, the following request is rejected, even though every ID lines up.

The table is dropping a required field. With the computer use toolset (`computer_toolset_20260801`) on the Messages API, each `tool_result` for a member tool such as `left_click` or `type` must echo `"toolset_name": "computer"` from the `tool_use` block that it answers:

```json
{
  "type": "tool_result",
  "tool_use_id": "toolu_01HqCF3nJ4Vzr8sTkPZ2wxYA",
  "toolset_name": "computer",
  "content": [{ "type": "text", "text": "OK" }]
}
```

A result that omits `toolset_name` is rejected, and so is one that names a different toolset from its `tool_use` block. The fix is to store the field and copy its value from each call onto the matching result.